The default for `use_cache` is `true`, which permits the Claude API's web fetch tool to return cached content for a URL. The parameter exists in `web_fetch_20260309` and later versions. Changing it to `false` bypasses the cache and increases latency, so the change is warranted in only two situations: the user explicitly asks for fresh content, or the source being fetched changes rapidly.